**Reaching a Claude Code session on a second computer or in the cloud**

Suppose a test run is going on your desktop and you want Claude on your laptop to ask it for status. The text leaves the laptop, travels through Anthropic servers, and reaches the desktop over the desktop's Remote Control connection. Opening a conversation of that kind takes Claude Code v2.1.225 or newer. If the target is a cloud session instead, Anthropic servers hand the text directly to it. Both cases are the remote side of cross-session messaging, unlike same-machine messages, which never touch Anthropic servers.